A missing rate stops only the lines that depend on it; the rest of a quote still gets priced. The user is told which rate is absent, which lines it holds up, and the two ways to supply it, by environment variable or on the plant's rates page. For the morning numbers, an unset downtime cost per hour means scrap alone is priced, with a plain statement that downtime is unpriced. The Claude for Manufacturing plugin works this way, with its `daily-production-report` skill handling the downtime case.